Free cash flow equals cash from operations (CFO) minus CapEx, the current ratio equals Current Assets / Current Liabilities, and ROIC is only approximated, as NOPAT / Invested Capital. Those three definitions are given alongside YoY revenue growth, FCF margin, the Debt/Equity ratio and four profit margins: gross, EBITDA, operating and net. Claude is told to compute all of them on the "Historical Metrics" sheet in Task 2 of the initiating-coverage skill in anthropics/financial-services.